Eight skills divide up the work of managing GoHighLevel AI agents from Claude. Building and listing agents falls to `create-ai-agent` and `show-ai-agents`; prompts to `write-agent-instructions`; actions and schedules to `set-agent-actions` and `set-agent-hours`; answer checks to `review-agent-answers`; on, off and suggestion mode to `switch-agent-mode`; and the rest of GoHighLevel to `more-gohighlevel-tools`. All eight come in the MakeBox plugin AI Agents for GoHighLevel.